Priya wrote her first agent with the Claude Agent SDK in Python, and her team now wants it inside a TypeScript service. She pastes `allowed_tools` and `max_turns` into the new file and wonders whether the names carry over.

Multi-word names change spelling between the languages. TypeScript's `Options` object uses camelCase, while Python's `ClaudeAgentOptions` uses snake_case. So `permission_mode` becomes `permissionMode`, `system_prompt` becomes `systemPrompt`, and `mcp_servers` becomes `mcpServers`. Single-word options need no translation: `agents`, `hooks`, `skills`, `plugins`, `resume`, `effort` and `sandbox` are spelled the same in both.

Her Python original:

```python
options = ClaudeAgentOptions(
    allowed_tools=["Read", "Glob", "Grep"],
    max_turns=8,
)
```

The TypeScript port:

```typescript
const options = {
  allowedTools: ["Read", "Glob", "Grep"],
  maxTurns: 8,
};
```

She passes that object to `query()` as `options`, and every field in it is optional.